`CLAUDE_CODE_PROCESS_WRAPPER`, the path of the corporate launcher through which Claude Code (v2.1.208 or later, not on Windows) starts its own processes, can be set in more than one place. When it is, the value in managed settings overrides both the value in `~/.claude/settings.json` and a value exported in the shell. As a result, users can't point the processes that Claude Code spawns from its own binary at a different launcher.